The claude-md-improver skill from Anthropic's CLAUDE.md Management plugin says what each of its recommended CLAUDE.md sections should hold. For the first four of the eight, Commands covers build, test, dev and lint; Architecture covers directory structure; Key Files covers entry points and config; and Code Style covers project conventions. CLAUDE.md gives Claude Code its project context, and the skill says to use only the sections that are relevant.